**Q: I'd rather not run a shell script to stand up Claude apps gateway on AWS. Is there a Terraform option?**

A: Yes. The anthropics/claude-code GitHub repository has a module at `examples/gateway/aws/terraform`. It is the Terraform equivalent of the AWS example's `setup.sh`, the script that runs the deployment walkthrough through the `aws` CLI. With the module, end-users provision and manage Claude apps gateway on ECS Fargate using `terraform apply`.

Know its status before relying on it. Like the other files in the AWS example, it is provided as a working example rather than a supported production deployment, and you are expected to adapt it to your own environment.